After a call, the Common Room plugin's call-prep skill matches attendees to Common Room records. It looks up each external attendee by email with `commonroom_list_objects`, and for anyone not found it offers to save the person with `commonroom_create_object`. The step covers external attendees only, and the skill never logs activities on the seller's teammates.